**What the custom-connector skill delivers**

Claude for Manufacturing is a reference-implementation plugin in Anthropic's anthropics/claude-plugins-official repository, provided as is and not actively maintained. Its custom-connector skill gets the plugin reading from a manufacturing system by working down a seven-tier access ladder: vendor MCP server (Tier 1), community MCP server (Tier 2), scoped API wrapper (Tier 3), read-only database view (Tier 4), Zapier bridge (Tier 5), screen automation (Tier 6) and scheduled export (Tier 7).

The main result depends on the rung. Tiers 1–6 end in a working connection, while Tier 7 ends in an export specification. Supporting documents go with it: a record of the tier decision, a field mapping document, a credential and scope record showing what access was granted, to what, and whether read or write, test results on the customer's real data shown back to the user, and a failure-mode note.

The top two rungs are different. Where a vendor or community MCP already exists, Claude builds nothing, and setup instructions for the customer's admin are the entire output. The skill treats an existing MCP as a setup task rather than an engineering one, and it calls these instructions its most common and most valuable product.

The field mapping document places the new system onto the plugin's consolidated dataset schema, defined in `shared/contracts/consolidated-dataset.md`, so that downstream skills read the new data without changing. In the skill's words, a connector that returns data in its own shape "has moved the problem, not solved it."

The failure-mode note explains how the connection breaks, what the breakage looks like and who repairs it. Claude is told to say this up front, while the customer is still paying attention, so that it is never first discovered in production.